**Q: Who qualifies for managing Claude Code and the Excel/PowerPoint/Word/Outlook add-ins from the Enterprise Admin Console?**

It is open to organizations that Anthropic has set up on the Enterprise Admin Console. As of the November 20, 2026 changelog entry, console setup for Claude Code and for the Claude for Microsoft 365 add-ins (Excel, PowerPoint, Word, and Outlook) is in beta for those organizations. Anthropic's changelog files the feature under the IT and admins department and the API account type. Admins in an eligible organization use the same console in which they manage Claude Desktop.